**An example adversarial review prompt for Claude Code**

Adversarial review in Claude Code has a fresh subagent, an agent uninvolved in building the output, check the work. Claude Academy offers this example prompt:

```text
Use a subagent to review the rate limiter diff against PLAN.md. Check that every requirement is implemented, the listed edge cases have tests, and nothing outside the task's scope changed. Report gaps, not style preferences.
```

The prompt identifies what to review (the rate limiter diff), what to compare it with (`PLAN.md`), three things to check, and what kind of findings to report.